A freight quoting agent drops older reasoning from its history each turn to stay lean. The plans it gets from a stronger model remain good, yet those consultations keep missing the cache and cost more than forecast.

The trimming comes from `clear_thinking`, a context editing setting. With the beta advisor tool (header `advisor-tool-2026-03-01`), any `keep` value other than `"all"` shifts the transcript quoted to the advisor model every turn, which breaks advisor-side cache hits. Only cost suffers; advice quality is unchanged. Setting `keep: "all"` restores a stable cache.

The same effect can occur with no explicit `clear_thinking` configuration. When thinking is on, these models default to `keep: {type: "thinking_turns", value: 1}`:

- Opus models before Claude Opus 4.5
- Sonnet models before Claude Sonnet 4.6
- Haiku models through Claude Haiku 4.5

Those defaults also need overriding with `keep: "all"`.